**The `rbac_group_id` filter dimension**

`rbac_group_id` restricts the Claude API's Get Skill Usage results (Claude Enterprise plan, `read:analytics` scope) to users of an RBAC (role-based access control) group. As a `filter[]` value it takes either the tagged id, `rbac_group_...`, as emitted in responses and by the spend-limits API, or a bare group UUID. It matches users who held the group at any point during each covered UTC day, a rule called time-of-usage attribution.

```http
GET /v1/organizations/analytics/skills?date=2026-03-02&filter[]=rbac_group_id:{id}
```